A publisher's bot counts the Slack guests in every channel and predicts whether Claude will answer there. It gets one case wrong: a channel shared with a printing partner has zero guests, and Claude stays quiet anyway.

The bot's assumption fails for shared channels. Claude Tag's guest policy, the `guest_policy` setting in the Claude Tag API (beta, Claude Enterprise organizations only), ordinarily applies while a Slack guest is in the channel. In channels shared through Slack Connect or across an Enterprise Grid, its guest restrictions can apply even with no guest present.

For such channels the bot should consider the policy regardless of its guest count. A `GET` request with `include_inherited=true` returns the policy that applies after inheritance. A value of `{"type": "restrict"}`, under which Claude doesn't answer, can explain the silence, and it is also the value when no level sets one.